Viktor's build script starts Claude Code with a small configuration file passed on the command line. Last night someone edited the file and left a stray comma. This morning Claude Code won't start at all, which puzzles him because the file only switches command isolation off.

The script passes the file like this:

```bash
claude --settings ./ci-settings.json
```

Claude Code 2.1.323 (November 12, 2026) changed start-up to stop when a `--settings` file meets two conditions together: it isn't valid JSON, and it has a `sandbox` key. The sandbox is the restricted environment in which Claude Code runs commands. The rule applies even when the `sandbox` key is one that turns the sandbox off, as in Viktor's file.

He removes the stray comma so that the file is valid JSON again, then reruns the script.